`compact-2026-01-12` is the beta header that the Claude Messages API requires for threshold compaction, the beta feature that summarizes older context automatically when input tokens reach a trigger. It is a separate identifier from the edit type, which is spelled `compact_20260112` and belongs in `context_management.edits`. The header value separates year, month and day with hyphens; the edit type has one underscore followed by an unbroken date.